**Q: New to this. When a stack trace lands in my lap, do I have to work out which thread of my Claude Code project it belongs in?**

Claude does that sorting for you. Paste the stack trace, a bug report, or a whole list of tasks into the project conversation whenever it comes up. For each piece of work, Claude either starts a thread, which is a separate session that does the task, or passes it to the thread already working in that area.

Not every message becomes a thread: Claude answers quick questions in place, right in the conversation. This is how Claude Code Projects works in its public beta on Pro, Max, Ultra, Team, and Enterprise plans.